**Azure-hosted Microsoft Foundry and the SDK toolsets**

The Azure-hosted form of Microsoft Foundry, listed as Microsoft Foundry (hosted on Azure), has seven models for the browser and computer use SDK toolsets, the Python and TypeScript classes for browser and desktop control. In beta through the Messages API, they are Claude Opus 5.5, Claude Opus 5, Claude Opus 4.8, Claude Sonnet 5.6, Claude Sonnet 5.5, Claude Sonnet 5 and Claude Haiku 5.5. Claude Opus 5.6 and all Claude Fable and Claude Mythos models are missing, which makes the list narrower than that of Microsoft Foundry (hosted on Anthropic).